**`anthropic.usage.compaction.*` attributes on the SDK client span**

`anthropic.usage.compaction.input_tokens` and `anthropic.usage.compaction.output_tokens` are OpenTelemetry attributes to add in when the Claude API compacts a request's context and you count that request from the Anthropic SDK's `anthropic.messages.create` span of kind `CLIENT`. Counting from that span is correct only for requests without API spans. The totals for such a request are:

```text
input  = gen_ai.usage.input_tokens  + anthropic.usage.compaction.input_tokens
output = gen_ai.usage.output_tokens + anthropic.usage.compaction.output_tokens
```